`inferenceVertexProjectId` and `inferenceVertexRegion` are Vertex AI connection keys in the managed configuration of Claude Desktop on 3P (third-party). Each is a string, available since version 1.2581.0. `inferenceVertexProjectId`, labeled "GCP project ID", gives the Google Cloud project ID for Vertex AI inference and is marked consent-required for bootstrap-delivered values. `inferenceVertexRegion`, labeled "GCP region", gives the GCP region where your Vertex AI Claude models are deployed.